A 2x2 matrix for healthcare needs two dimensions to form its four quadrants. Technology enablement × service breadth is one common choice, and care setting × payer mix is a second. Those two pairs make up the Healthcare line under the heading "2x2 Matrix: Common Axis Pairs by Industry" in the Frameworks Reference, a file of the competitive-analysis skill in the Market Researcher agent plugin from Anthropic's anthropics/financial-services repository.